**`claude_code_usage_data_deleted`**

`claude_code_usage_data_deleted` is an activity type in the Claude Compliance API feed, read with `GET /v1/compliance/activities`. It records that all of the organization's Claude Code usage data was deleted from its usage analytics. The object has a required `actor` field and the optional fields `type`, `id`, `created_at`, `organization_id` and `organization_uuid`.